The plan approval step of eval hill-climbing comes before any file in the codebase is touched. Hill-climbing means improving a Claude-powered app against a fixed eval by running it, reading failures, changing something and running again. The plan put to the app owner has three pieces: a scope table, a decision about who applies each round's changes, and a short paragraph describing the approach. A clear yes is required before the loop begins. With an approved plan, the owner can let the loop run without checking in every twenty minutes.